Before his university's IT department spends months writing procedures for AI agents, a manager asks who holds the file format and whether the work would carry over to another platform.

Anthropic published Agent Skills, its format for folders of instructions, scripts and resources that agents load on demand, as an open standard in December 2025. On October 22, 2026, Anthropic donated it to the Agentic AI Foundation under the Linux Foundation, where MCP, the standard for agent connectivity, also sits.

Anthropic's stated belief is that skills, like MCP, should be portable across tools and platforms. In its words, "The same skill should work whether you're using Claude or other AI platforms." The department's skills could therefore be used in Claude and in any other agent product that supports the open standard.